**How can I tell whether a teammate or one of our API keys sent a given invite?**

Read `created_by` on the `BetaOrganizationInvite` object that the Claude API's Create Invite endpoint (`POST /v1/organizations/invites`, beta organization API) returns. It records the sender, which can be a User, a service account, an API key or Anthropic, and it is null if the sender isn't recorded. A person shows up with `type: "user_actor"` and a `user_id`:

```json
"created_by": {
  "type": "user_actor",
  "user_id": "user_01WxYzAbCdEfGhJkMnPqRsTu"
}
```

An API key shows up with `type: "api_actor"` and an `api_key_id`. Separate actor objects exist for service accounts (`BetaOrganizationInviteServiceAccountActor`), Admin API keys (`BetaOrganizationInviteAdminAPIKeyActor`) and Anthropic (`BetaOrganizationInviteAnthropicActor`), so your code should allow for those and for null.